Priya maintains three repositories and keeps pasting the same security reminders into her Claude Code prompts. Some apply to everything she writes, some to one team's codebase, and a few are her own preferences.

Claude Code's security-guidance plugin, which reviews Claude's code changes for vulnerabilities during a session, can read these reminders from a Markdown guidance file. It looks in three places, no matter how the plugin was enabled:

- **User:** `~/.claude/claude-security-guidance.md` applies to every project on her machine.
- **Project:** `.claude/claude-security-guidance.md` is checked in with the repository.
- **Project local:** `.claude/claude-security-guidance.local.md` holds personal overrides, and she should add it to `.gitignore`.

Her universal reminders go in the user file, team rules in the project file, and her preferences in the local one. The same locations apply to `security-patterns.yaml`, the file of custom regex and substring rules for the per-edit check.